**Q: I figured I could run `/ship` in Claude Code, type `/background`, and let it look after the PR out of sight. Instead it says "A watch is on". Why won't it move?**

A session can't go to the background while a watch is on. The watch is Claude's ongoing work on your pull request, begun by `/ship` or `/steward`. If you press `←` or type `/background` during one, Claude Code shows `A watch is on`, `The watch's limits still hold`, or `/ship is still starting` (or the same wording for `/steward`) and leaves the session where it is. To move the session, first take the step that the message names, for example typing `/steward stop`. That command ends the watch.